# Questions and answers: what happens between calling `messages.create()` and seeing an error

These answers describe the default behavior of the Anthropic Python SDK, the `anthropic` package that calls the Claude API.

**Does one method call always send one HTTP request?**
No. For certain failures the SDK retries on its own, at most twice, so a single call can produce three attempts.

**Which failures count?**
Connection errors and timeouts are retried. So are responses with status 408 Request Timeout, 409 Conflict or 429 Too Many Requests, and any 5xx server error.

**Is the status code the final word?**
Not when the response carries an `x-should-retry` header. That header holds `true` or `false`, and the SDK obeys it in place of the status. A 500 response marked `x-should-retry: false` is therefore not retried, even though 5xx errors normally are.

**How long is the pause before the next attempt?**
The SDK waits for the period that the `retry-after` header gives. Otherwise it uses a short exponential backoff, meaning that the pauses grow from one attempt to the next.

**When does a request count as timed out?**
A non-streaming request has a default limit of 10 minutes. The exception that signals a timeout is `APITimeoutError`. Because timeouts are on the retry list, a timed-out request is sent again twice by default.

**What if my request simply needs more time than the timeout allows?**
For a non-streaming request whose expected latency is longer than the timeout, the client closes the connection and retries without having received a response.